**Avoiding gaps in a paged listing when the rate limit hits**

To keep a paged Claude Compliance API listing complete, move the pagination cursor (the marker for the next page) only after a page has arrived successfully. A request rejected for rate limiting delivers nothing, which leaves the cursor you already hold as the right one to resend. Pause before resending. Without a wait header, for example behind an intermediary that removes it, the pauses run 1, 2, 4 seconds and onward, capped at 60. When the 429 does include `retry-after`, its number of seconds sets the pause.